# Questions and answers: Claude Code 2.1.330 with gateways, cloud providers and connectors

All answers describe Claude Code 2.1.330, released on November 20, 2026.

**Our organization is managed in Anthropic's Enterprise Admin Console. How does a developer get connected?**
By running `claude auth login`. This release added sign-in for such organizations, after which the organization's settings are applied and Claude Code uses the organization's gateway or cloud provider.

**Our gateway exposes a custom model name with "sonnet" in it. Which system prompt does it get?**
If Claude Code doesn't recognize the name, it gets the shorter system prompt. The release changed unrecognized names containing "sonnet" or "haiku" to be handled like any other unrecognized name. Setting `CLAUDE_CODE_SIMPLE_SYSTEM_PROMPT=0` switches all models to the full prompt.

**A subagent fell back to a different model. What do the agents it starts run on?**
The fallback was changed to carry over. Forks and agents without a model that the subagent starts afterward run on the fallback, and any agents they start use its Bedrock region.

**Does a skill's `model` setting affect compaction?**
Not for skills that Claude runs, apart from `context: fork` skills, which this change left out. Version 2.1.330 kept compaction, `/recap`, forks and subagents on the session's model even when such a skill names another one.

**We denied a claude.ai connector by name, yet another connector at the same URL still appears. Why?**
A name entry in `deniedMcpServers`, the list of blocked MCP servers, was changed to cover only the connector it names. Denying the exact URL blocks all the connectors at that URL.